**Error: budget not less than `max_tokens`**

```text
`max_tokens` must be greater than `thinking.budget_tokens`.
```

These are the opening words of a 400 `invalid_request_error` on the Claude API. It appears when the extended thinking budget, `budget_tokens`, equals or exceeds `max_tokens` while interleaving (thinking after tool results, from the `interleaved-thinking-2025-05-14` beta) isn't in effect. Either number can move to fix it: raise `max_tokens` or lower the budget.